"What is this whole book worth, and how sensitive is it to rates?" a pension fund trustee asks her investment officer, who has a list of bonds but no totals.

The pricing step of the `/review-fi-portfolio` command supplies those totals. The command is part of the partner-built LSEG Financial Analytics Plugin in Anthropic's anthropics/financial-services repository. It tells Claude to call the `bond_price` tool with all identifiers and to extract, for each bond, the clean and dirty price (without and with accrued interest), yield, duration, convexity, DV01 (the change in value for a one basis point move in yield) and currency.

Claude is then told to aggregate four portfolio-level figures: weighted yield, weighted duration, total DV01 and total market value. Total market value answers the trustee's first question, while weighted duration and total DV01 address her second.